The `anthropic-priority-*` response headers report Priority Tier token rate limits on the Claude API and apply to Priority Tier only. For input, they are `anthropic-priority-input-tokens-limit`, `anthropic-priority-input-tokens-remaining` and `anthropic-priority-input-tokens-reset`. For output, they are `anthropic-priority-output-tokens-limit`, `anthropic-priority-output-tokens-remaining` and `anthropic-priority-output-tokens-reset`. Each trio gives the maximum tokens within any rate limit period, the tokens left (rounded to the nearest thousand), and the RFC 3339 time of full replenishment.